To keep the Claude for Healthcare plugin's local data somewhere other than the default `~/.claude/data/healthcare`, a user changes the parent directory rather than each component's folder. Every component adds its own name beneath whatever parent is in effect. The conventions file `plugins/healthcare/CLAUDE.md` in anthropics/healthcare gives the environment variable for this override as `$CLAUDE_HEALTHCARE_DATA`.